**My Claude Managed Agents session was open for three hours, but the agent worked for only 45 minutes of that. Which number gets billed?**

The 45 minutes, provided that is how long the session's status was `running`. Session runtime costs $0.08 USD per session-hour, is measured to the millisecond, and accrues only in the `running` status, so 45 minutes comes to $0.06 USD, with tokens billed separately. Time in `idle` (waiting for your next message or a tool confirmation), `rescheduling` or `terminated` isn't counted.

One exception matters: a session with async tools stays `running` while other work continues, even when a tool call is waiting for your answer, so that wait accrues runtime. On Amazon Bedrock, AWS does the billing and this rate doesn't apply.